**Q: My plan for a Claude API agent: keep `max_tokens` tight and auto-retry whenever an attempt gets truncated. Reasonable?**

Retries rarely rescue that design. The `max_tokens` parameter caps one response, and the model can't see it. Retry at the same cap and most truncated attempts fail again. Retry at a higher cap and you pay for the wasted first attempt on top of the new one, because discarded turns are still billed.

Give the agent enough room from the start: 64,000 tokens for agentic work, or the maximum of 128,000 when a single cut-off attempt is costly. You pay for the tokens generated rather than for the cap itself. Stream responses of that size, count `stop_reason: max_tokens` as a failure, and reduce spend through the effort parameter instead.